To keep releases moving, a developer at a pharmacy chain added a shortcut: whenever a new Claude add-on is refused for a duplicate name, push the files onto whichever add-on holds that name. A reviewer flags it as risky.

The reviewer is right. In the Plugins API for Claude Enterprise organizations, a `409` `plugin_name_taken` from `POST /v1/organizations/plugins` says the name is already used in that marketplace, and someone else might have made that plugin. The safe order is:

1. If an earlier attempt of yours might have created the plugin, first find out whether that upload was stored.
2. Upload a version to `details.plugin_id` (through `POST /v1/organizations/plugins/{plugin_id}/versions`) only when it is the plugin you meant to update.
3. Otherwise, or when `details.plugin_id` is absent, change the manifest `name` and upload under the new name.